**`PluginMarketplaces.Get`, `Update` and `List` in the Anthropic Go SDK (beta)**

`client.Beta.Organization.PluginMarketplaces.Get` sends GET to /v1/organizations/plugin_marketplaces/{marketplace_id}, and `PluginMarketplaces.Update` sends POST to that path. Each takes a marketplace ID string and returns `*anthropic.BetaPluginMarketplace`. `PluginMarketplaces.List` takes no marketplace ID argument, calls GET /v1/organizations/plugin_marketplaces, and returns `*pagination.PageCursor[anthropic.BetaPluginMarketplace]`. All three are beta methods of the Anthropic Go SDK for an organization's plugin marketplaces, and each has its own params type.

```go
// anthropic.BetaOrganizationPluginMarketplaceGetParams
m, err := client.Beta.Organization.PluginMarketplaces.Get(ctx, marketplaceID, getParams)
// anthropic.BetaOrganizationPluginMarketplaceUpdateParams
m, err = client.Beta.Organization.PluginMarketplaces.Update(ctx, marketplaceID, updateParams)
// anthropic.BetaOrganizationPluginMarketplaceListParams
page, err := client.Beta.Organization.PluginMarketplaces.List(ctx, listParams)
```